An upgrade of self-hosted Claude Managed Agents can change how workload authorization grants (WAG, in beta) work, and that matters to the authorization servers that exchange the signed grants for agents' OAuth access tokens. Every administrator of such an authorization server should therefore be told about grant changes. To find them, the operator checks the incoming release's `CHANGELOG.md`, and does so before the upgrade.